**First page of a run, and no flow directory yet**

Reviewing inputs can be the earliest step of eval work with the `claude-api` skill, before any flow directory exists. In that case the directory gets created, and two things go into it side by side: one self-contained `.html` file and its build script. Every custom eval or hillclimb page is laid out this way. The file name is a separate one chosen for the page, and it is never `report.html`.